Helen administers IT for a consultancy whose staff work from homes, hotels and client offices. She needs to choose a hostname for the company's Claude Code sign-in service and worries that the scattered laptop addresses will disqualify it.

A private address for the Claude apps gateway settles it. At sign-in, Claude Code refuses a gateway whose hostname resolves to a public IP address, but it accepts one on a private address. Helen puts the gateway behind an internal load balancer or a VPN and gives it a hostname that resolves only to private addresses, such as RFC 1918 ranges or the CGNAT range `100.64.0.0/10`.

The word "only" matters, so the hostname's DNS records must not include a public address. With a private gateway address, the users' machines can be on any address, which covers her travelling consultants.